**Q: I saw something called Tinydot in the Claude marketplace. What is it for?**

Tinydot is a plugin listed in the Claude marketplace for working on tinydot sites. With it, you can write, edit, review and customize those sites through Claude. It offers two routes to your content. One is the tinydot folder on your Mac, where Claude works from the folder on that computer. The other is the tinydot connector, which the listing says works anywhere. The listing sums it up this way: "Write, edit, review and customize tinydot sites from the tinydot folder on your Mac, or through the tinydot connector anywhere".